**Every tutorial I've seen exports `ANTHROPIC_API_KEY`, so I take it that's the one and only way to authenticate with Claude?**

It's a way, though there are others. That variable holds a Developer API key, a secret created in the Claude Console that lets your code call Claude, and the SDK and the CLI read it automatically. Claude Platform also has authentication methods that don't use a key at all, so you might never need to create one.

Compare the platform's authentication options before generating a key. If you do settle on one, remember that the Console shows its full value only once and that its **Expires** setting is fixed at creation.